A revenue operations analyst is reviewing tool calls from a prospecting run and wants to know which one produced the first batch of companies and how many results it asked for.

With the Apollo plugin's `/apollo:prospect` skill, the company search is step 2, right after the ideal customer description is parsed into filters. The skill uses the tool `mcp__claude_ai_Apollo_MCP__apollo_mixed_companies_search` with these settings:

- `q_organization_keyword_tags` for industry or vertical
- `organization_num_employees_ranges` for size
- `organization_locations` for geography
- `per_page` set to 25

So the call she is looking for filters on industry, headcount and location and requests a page of 25 companies. Those results feed the next step, in which the domains of the top 10 are enriched with revenue, funding and headcount data.